Shrinking the number of optional parameters is the remedy when strict schemas sent to Claude Fable 5.2 grow too complicated. A search tool's `sort_order`, for instance, may always have a sensible default, so it can join the `required` list and Claude can supply that default in the call. On Claude 5.5 and earlier models, including Claude Mythos Preview, this approach addresses two structured outputs problems: reaching the optional parameter limit, and receiving the error `Schema is too complex for compilation.`